**Quick check before I install: the npm package for Zoom's prebuilt web video UI is `@zoom/videosdk-zoom-ui-toolkit`, right? And where are the docs and the repo?**

Yes, that is the package for the Zoom Video SDK UI Toolkit for Web, the pre-built, low-code video chat UI powered by Zoom Video SDK. Install it with:

```bash
npm install @zoom/videosdk-zoom-ui-toolkit --save
```

Its npm page is https://www.npmjs.com/package/@zoom/videosdk-zoom-ui-toolkit. According to the UI Toolkit reference in the Zoom plugin for Claude (`anthropics/knowledge-work-plugins`), the official documentation is at https://developers.zoom.us/docs/video-sdk/web/ui-toolkit/, and the GitHub repository is `zoom/videosdk-zoom-ui-toolkit-web`, found at https://github.com/zoom/videosdk-zoom-ui-toolkit-web. The repository name carries a `-web` suffix that the npm package name does not have.